Month after month, the cash forecast at a small events agency looks rosier than reality. The founder suspects that staff card purchases reach the books late, and she can never recall the exact account balance when asked.

The cash-flow-snapshot skill in Anthropic's small-business plugin uses Ramp for both problems. Ramp supplies card spend that has not hit the books yet, which the skill calls "the most common reason a forecast is quietly optimistic." Ramp also holds real business and treasury account balances with history. When the owner banks with Ramp, those balances give a sourced opening balance, the starting cash figure for the forecast, rather than a number the owner had to remember. The forecast logic does not change, and the full mapping is in `reference/v2_sources.md`.